A product manager who wants a stronger product requirements document (PRD) might be tempted to keep rephrasing the prompt. Better inputs pay off more. Supplying the organization's actual template, choosing one existing PRD they like, and answering the interview questions honestly improve the result more than new wording does. This holds because what Claude Cowork returns depends mostly on the material it is given.